Oksana wrote one generic Go helper that accepts the result of any listing call in her dashboard. It compiled for agents and for memory stores, then failed with a type mismatch on the list of past runs.

The cause is a different pagination type in the Anthropic Go SDK (anthropic-sdk-go). The beta method `client.Beta.Bedrock.Sessions.List` calls GET /v1/sessions and returns `*pagination.BidirectionalPageCursor[anthropic.BetaManagedAgentsBedrockSessionListItem]`. Her helper was written for `*pagination.PageCursor`, which is what the `List` methods for agents, agent versions, session events, threads, thread events and memory stores return in the `client.Beta.Bedrock` namespace.

```go
// params is an anthropic.BetaBedrockSessionListParams
page, err := client.Beta.Bedrock.Sessions.List(ctx, params)
// page: *pagination.BidirectionalPageCursor[anthropic.BetaManagedAgentsBedrockSessionListItem]
```

To fix the build, she declares the code that handles sessions against `BidirectionalPageCursor` and leaves the existing helper in place for the other lists.